**Worked example: following up on a meeting with the Evernote plugin**

Suppose a user keeps a recording of a planning meeting in Evernote, along with a photo of the whiteboard, and never typed up a summary. The user has added the Evernote plugin from the Claude marketplace, which links their account to Claude through the Evernote MCP server. The steps below rely on capabilities that the plugin's listing describes.

**Finding the material.** The user asks Claude to find the meeting. The listing says the server's search extends to transcribed audio and video and to text inside photos, images and scanned documents. A recorded meeting and a whiteboard shot can therefore turn up in results next to written notes, as can a handwritten page or a receipt.

**Opening the note and its files.** The plugin's note tools include `get_note`. Files attached to a note can be downloaded and new ones uploaded, and the two attachment tools are `get_attachment` and `finalize_attachment`.

**Writing up the outcome.** A summary can go into a new note or into the existing one. The tool list has `create_note` and `edit_note`, alongside `move_notes`, `delete_note` and `restore_note`.

**Recording action items.** The server manages tasks inside notes, so each follow-up can be created as a task. The task tools include `create_task`, `get_task` and `delete_task`. Status and due dates can be updated as the work moves along.

**Checking in later.** A week on, the user asks what is outstanding. The server can find tasks the user owns or has been assigned, filtered by priority.